Rukmini builds a contract-summarizing tool, and her company reaches Claude through Google Cloud's Google managed offering. She wants to know how large a prompt is before she sends it for a reply. Out of habit she starts typing a URL that ends in `/v1/messages/count_tokens`.

The feature she needs is Claude's Token Count API (beta reference). It counts the tokens in a Message, including tools, images and documents, without creating the Message. On Google Cloud (Google managed), however, the address is different, and the request goes here:

```
https://aiplatform.googleapis.com/v1/projects/$ANTHROPIC_VERTEX_PROJECT_ID/locations/global/publishers/anthropic/models/count-tokens:rawPredict
```

Rukmini drops the `/v1/messages/count_tokens` path, sets `ANTHROPIC_VERTEX_PROJECT_ID` to her project, and posts her JSON body to this URL. The body still carries `messages` and `model`, for example `claude-opus-5-5`.